**Q: Several managed sources set our Claude Code `allowManaged*Only` locks differently. Can the strictest one win? We also have a team on `policyHelper`.**

Yes, with the `managedSourcesBehavior` merge opt-in. When `managedSourcesBehavior` is set to `"merge"`, Claude Code looks across the managed sources and, for every `allowManaged*Only` lock, applies the strictest value that any of them sets. This is a different key from `parentSettingsBehavior`, which concerns settings passed by host apps. Your `policyHelper` team follows a separate rule: on fleets where `policyHelper` supplies managed settings, Claude Code reads the locks only from the helper's output, so the helper has to emit them itself.